**Q: Is Helm the only way to install an MCP tunnel for Claude Enterprise? I've got a plain Linux box.**

Helm is one of several methods. On a Linux host, you can deploy the tunnel stack with Docker Compose. The other setup path covers Helm, Argo CD, `kubectl apply` and Kustomize. For a new install, follow the setup procedure for your method from its start.

The method can affect your certificate choice. Deploying with `kubectl apply` or Kustomize requires your own server certificate, which means that you create the certificate authority (CA), an Owner or Primary Owner adds it in claude.ai, and you issue and renew the server certificate for the stack's proxy.